**Telling which Inference hooks state is active from its behavior**

When a deny verdict from an organization's AI security server stops a request, Claude Enterprise Inference hooks are in the Enforcing state, which means **Enforce verdicts** is on with **Mode** at either **Block the request** or **Allow the request**. If verdicts come back yet denied requests still go through, the state is Shadow, reached by keeping **Enforce verdicts** on and selecting **Shadow mode**. A configuration that never contacts the server and inspects nothing is Off, the result of leaving **Enforce verdicts** switched off.